Swapping only the model name seemed sufficient to Aiko, who maintains a subtitle translation tool for crime dramas. Her fallback code copies the declined request, changes `model` from `claude-haiku-5-5` to `claude-sonnet-5-5` and resends it. A colleague asks whether the second model goes easier on a request because it is a retry.

It does not. When a Claude API request comes back with `stop_reason: "refusal"` and the developer's own code retries it elsewhere, the second model validates that request in the usual way. Every setting in it therefore has to fit the model that now receives it, whichever model the settings were first chosen for.

Before shipping, Aiko goes through her request with `claude-sonnet-5-5` in mind. Claude Platform's checklist titled "Settings to change in your own retry" lists what to check, and she adjusts anything that doesn't suit the second model.